Nadia builds a tool for a logistics firm and wants each agent run on Amazon Bedrock to start with some material already attached to its sandbox. She needs to know what kinds of attachment the API will accept.

In the Claude Managed Agents beta API for Amazon Bedrock, a resource for a session's sandbox is described by `BetaManagedAgentsBedrockSessionResourceParams`. It is a union, so each resource Nadia supplies takes exactly one of four types:

```
BetaManagedAgentsMemoryStoreResourceParam
BetaManagedAgentsS3MountResourceParams
BetaManagedAgentsS3ObjectResourceParams
BetaManagedAgentsSandboxPathResourceParams
```

These cover a memory store, an S3 mount, an S3 object and a sandbox path. One condition applies to her choice: with any type other than `memory_store`, the session's agent must have the `read` tool enabled, or the create-session request fails with a 400 error.